**Q: We run on Claude Platform on AWS. Do I add a workspace to a telemetry destination with a Bearer API key?**

The Claude Platform on AWS request for the beta Add a Telemetry Destination Workspace endpoint is signed with SigV4 using AWS credentials, and it goes to a regional host:

```bash
curl https://aws-external-anthropic.$AWS_REGION.api.aws/v1/organizations/telemetry_destinations/$DESTINATION_ID/workspaces/$WORKSPACE_ID \
    -X POST \
    -H 'anthropic-version: 2026-10-21' \
    --aws-sigv4 "aws:amz:$AWS_REGION:aws-external-anthropic" \
    --user "$AWS_ACCESS_KEY_ID:$AWS_SECRET_ACCESS_KEY" \
    -H "x-amz-security-token: $AWS_SESSION_TOKEN" \
    -H "anthropic-workspace-id: $ANTHROPIC_AWS_WORKSPACE_ID"
```

The `--aws-sigv4` option names the region and `aws-external-anthropic`, `--user` passes the access key ID and secret, and `x-amz-security-token` carries the session token. The workspace being added is `$WORKSPACE_ID` in the path, while the `anthropic-workspace-id` header takes `$ANTHROPIC_AWS_WORKSPACE_ID`.